**How to test a telemetry destination in the Claude API**

A telemetry destination is an OpenTelemetry destination that an organization registers with the Claude API. These steps check how one answers when the API sends it a span.

1. Register the destination if it does not exist yet. Registration for the organization is a single call:

```
POST /v1/organizations/telemetry_destinations
```

2. Call the test endpoint with the destination's ID:

```
POST /v1/organizations/telemetry_destinations/{destination_id}/test
```

The API sends exactly one span, named `anthropic.test`, using the headers registered for that destination. It makes one attempt with no retries and then reports what the destination answered.

3. Read `result` in the response rather than relying on the HTTP status. The endpoint returns 200 whether or not the destination replied with a 2xx status, so a 200 alone does not show that the test passed. The `result` value is a `TelemetryDestinationTestResult`. Its type is `success`, or its type is `failure` and `error` gives the reason.

4. Leave 10 seconds before testing the same destination again. A request that arrives sooner may be answered with status 429.

Running a test leaves the destination as it was: its configuration, its `state` and its `delivery_health` (the most recent delivery results that the API records for it) do not change. The destination does not have to be enabled either, because a disabled destination can be tested too.